`clear_tool_uses_20250919` needs only its `type` field to work. This strategy, called tool result clearing, is part of the Claude API's context editing beta and removes the oldest tool results once a conversation passes a threshold. An edit with no other fields is valid, and every remaining configuration option takes its default. The Python SDK call looks like this:

```python
response = client.beta.messages.create(
    model="claude-opus-5-6",
    max_tokens=4096,
    messages=[{"role": "user", "content": "Search for recent developments in AI"}],
    tools=[{"type": "web_search_20250305", "name": "web_search"}],
    betas=["context-management-2025-06-27"],
    context_management={"edits": [{"type": "clear_tool_uses_20250919"}]},
)
```